**The full stored history after a turn on Claude Opus 4.7**

The stored history, with the original system prompt and tools, is what you send once a conversation leaves a model that rejects `role: "system"` messages, like Claude Opus 4.7, for one that accepts them. Anything else can fail the prefix check, which tests whether `system`, `tools`, or earlier messages changed, and get a 400 error. On the Claude API, the temporary changes are safe on models without preserved thinking, since the check skips those models and their blocks.